**`1.1.1.1`, `2606:4700:4700::1111` and `/etc/resolv.conf` as test targets**

`1.1.1.1` and `2606:4700:4700::1111` are the internet addresses that a self-hosted Claude Managed Agents sandbox on Kubernetes probes at startup, on TCP ports 53, 80, and 443, when `egress.mode` is `closed` or `gateway`. The servers named in the pod's `/etc/resolv.conf` are the cluster DNS target. They are probed on TCP port 53, and only in `closed` mode. The sandbox doesn't start if any of these connections succeeds.